A general counsel has board meetings all afternoon and a licensing agreement that still needs a full review. She has no time to direct each step herself. She wants to hand off the whole job and get back results that come with citations.

The GC AI plugin, available in the Claude marketplace, includes gc-ai-analyst for delegating work like this. It autonomously runs a complete GC AI legal task end to end. The listing names the work it can cover: uploading documents, running a review playbook, or asking grounded questions. When the task is done, gc-ai-analyst reports back with cited findings. In her case, the delegated task could be running the licensing agreement through a GC AI review playbook, with the cited findings reported to her afterward.